After a music festival, the organizers hold 4,000 attendee comments in a Python list. Their developer has hand-written three bulk request entries by copy and paste and can see that approach will not reach four thousand.

With the Message Batches API in the Anthropic Python SDK, a list comprehension over `enumerate` builds every entry. Each `Request` pairs a `custom_id`, the label that identifies it in the results, with ordinary message parameters:

```python
from anthropic.types.message_create_params import MessageCreateParamsNonStreaming
from anthropic.types.messages.batch_create_params import Request

requests = [
    Request(
        custom_id=f"classify-{i}",
        params=MessageCreateParamsNonStreaming(
            model="claude-haiku-5-5",
            max_tokens=1024,
            messages=[{"role": "user",
                       "content": f"Classify as positive/negative/neutral (one word): {text}"}]
        )
    )
    for i, text in enumerate(comments)
]
batch = client.messages.batches.create(requests=requests)
```

The index `i` gives each comment its own ID. One batch holds up to 100,000 requests or 256 MB.